Tomás wrote a lookup function for his library's catalogue agent with named parameters and a plain string as its return value. He wants to know whether that shape suits a custom tool in the Claude Agent SDK for Python. The SDK's tool shape is different: an async function that accepts one `args` dict and returns a dict.

```python
from claude_agent_sdk import tool

@tool("find_book", "Use to look up a book by title", {"title": str})
async def find_book(args: dict) -> dict:
    title = args.get("title", "")
    return {"content": [{"type": "text", "text": f"Shelf B3: {title}"}]}
```

Inputs come out of `args`, and `args.get("title", "")` supplies an empty string when the key is missing. The result goes back under a `content` key holding a list, where a text item has `"type": "text"` and a `"text"` value.